When an older email is missing from Claude's search results, a retention policy may have moved it to the In-Place Archive, also known as the Online Archive mailbox. That mailbox is separate from your primary Outlook mailbox and lies outside what the Microsoft 365 connector searches. The Archive folder inside the primary mailbox is different: Claude covers it along with all the other folders there. Two fixes exist: paste the message's content from Outlook into the chat, or return the message to a primary mailbox folder.